**Webhooks and telemetry under CMEK: four similar names, four rules**

Two kinds of webhook and two kinds of telemetry appear on Claude Platform, and customer-managed encryption keys (CMEK) treat each differently.

| Item | Encryption under CMEK |
| --- | --- |
| Claude Managed Agents (beta) webhooks | Customer's key |
| Organization webhooks (beta) | Split by field |
| Telemetry network traffic such as OpenTelemetry | Anthropic's key |
| Claude Code operational telemetry through a gateway or proxy | CMEK does not apply |

**Managed Agents webhooks** belong to a covered group with agent configurations, environments, sessions and their events, memory stores (beta) with their memories and memory versions, and dreams (research preview). Vault credential values are the exception and use Anthropic's key.

**Organization webhooks** depend on the Default Workspace. If it uses a key, that key encrypts each endpoint's name, description, and signing secret. Every other field, including the endpoint URL and event types, uses Anthropic's key. The feature stays available on the Claude API, but while Anthropic can't use the Default Workspace's key, endpoints that depend on it lose their events.

**Telemetry network traffic** stays under Anthropic's key together with audit logs and the Activity Feed, so that a customer can maintain compliance even if its key can't be used. An OpenTelemetry destination's name, endpoint URLs, and request headers are under Anthropic's key as well, and the header values are write-only, never returned in API responses.

**Claude Code's operational telemetry** falls outside CMEK when Claude Code connects through an LLM gateway or proxy with a custom `ANTHROPIC_BASE_URL`. Setting the `DISABLE_TELEMETRY` environment variable to `1` turns it off.